# Two directions of TLS in the MCP Inspector

TLS appears on two separate paths in the MCP Inspector, and the settings for one do nothing for the other.

| | Browser to Inspector UI | Inspector to MCP server |
| - | - | - |
| Need | Serve the web UI over `https` | Trust a self-signed or private certificate |
| Variables | `INSPECTOR_TLS_KEY_PATH`, `INSPECTOR_TLS_CERT_PATH` | `NODE_EXTRA_CA_CERTS` (preferred) |

**Inbound.** The key variable names a PEM private key, and the certificate variable names the matching PEM certificate or chain. Both are required:

```bash
INSPECTOR_TLS_KEY_PATH=./ui-key.pem \
INSPECTOR_TLS_CERT_PATH=./ui-cert.pem \
mcp-inspector
```

Startup fails if just one is set, if a file cannot be read, or if the key and certificate do not form a usable pair. The listener never retreats to plain `http` in those cases. A blank value is treated as unset, so a blank key path beside a real certificate path is the one-sided case.

Coverage stops at the UI listener. The MCP Apps sandbox listener and the app-origin listener continue to speak `http`. One effect reaches the Inspector CLI: its `--print-handoff` flag emits a deep link beginning with `https://` when both variables are set.

**Outbound.** An MCP server with a self-signed or privately issued certificate, `https://localhost` for instance, fails to connect and reports only a generic fetch error. Marking the certificate as trusted in the browser has no effect, since every client connects from Node, and the web client does so from its backend. The trust belongs in a PEM file passed through `NODE_EXTRA_CA_CERTS`.